`computer_toolset_20260801`, the computer use toolset required by Claude Sonnet 5.6, is adopted in three steps when code comes from an earlier tool version:

1. Put the toolset in place of the old tool, and delete that tool's beta header.
2. Update the request and the agent loop, since Claude Sonnet 5.6 can send several actions in one turn with the toolset.
3. Take out any `fine-grained-tool-streaming-2025-05-14` beta header, which returns a 400 error alongside the toolset. Set `eager_input_streaming: true` on each user-defined tool that needs it instead.